Four disable reasons are defined for an Anthropic telemetry destination: `caller`, `invalid_address`, `redirect` and `sustained_failure`, each nested under `state.disabled.reason`. The schema shows no fields beneath any of them, and it likewise shows none beneath `state.enabled`. These five nested attributes are part of the `anthropic_telemetry_destination` data source in the Anthropic Terraform provider.